**My manager keeps asking whether a control is "designed effectively." What does that mean in Anthropic's audit-support skill, and how would I check it?**

In the audit-support skill of Anthropic's finance plugin, design effectiveness asks whether a control is properly designed to prevent or detect a material misstatement in the relevant assertion. You evaluate it with a walkthrough, which means tracing a transaction end-to-end through the process. The evaluation confirms two things: that the control is placed at the right point in the process, and that it addresses the identified risk. The skill says this work is performed at least annually, or when processes change.